**`BetaClaudeCodeUsageReport` and cursor pagination**

`BetaClaudeCodeUsageReport` is the object returned by the Claude API's beta endpoint `GET /v1/organizations/usage_report/claude_code`. It has three fields. `data` is the array of Claude Code usage records. `has_more` is true when further records exist beyond the current page. `next_page` is an opaque cursor token, or null when no pages remain. Passing the `next_page` value in the optional `page` query parameter fetches the following page.

```json
{
  "data": [],
  "has_more": true,
  "next_page": "page_MjAyNS0wNS0xNFQwMDowMDowMFo="
}
```

The records inside `data` are omitted above.